Streaming is among the features supported by the Claude SDK tool runner, the beta helper that calls the API, executes your tool functions and returns results until Claude stops calling tools. A custom-tool agent on the Messages API can therefore stream its responses and keep the automated loop. The manual agentic loop is called for by other needs: human-in-the-loop approval, custom logging, conditional execution or async tools.